A furniture retailer is moving its product description generator from the first-party Claude API to Amazon Bedrock. The old code chose US-only processing with one field in each request, and the developer doing the port expects to carry that field over unchanged.

The field is `inference_geo`, the Messages API parameter that selects where model inference runs. On Amazon Bedrock it is not applicable, because the inference region there is determined by the endpoint URL or inference profile. The same holds for Claude Models on Google Cloud (Google managed). For the port, the developer drops the field and expresses the region through the endpoint URL or inference profile that the application calls.

Similar platform names are easy to confuse here. Claude Platform on AWS and Claude Models on Google Cloud (Anthropic managed) are separate offerings, and both do accept `inference_geo` with Claude 4.6 and later models.